Limble is the CMMS (computerized maintenance management system) used as the worked example in the downtime record contract of Anthropic's claude-for-manufacturing plugin. It is not one of the plugin's four supported connectors; it is added through the `custom-connector` skill. Because of that, the contract treats having no live CMMS connector as the default case for the handoff from `breakdown-diagnosis` to `daily-production-report`.